In a household-budgeting app, the user's message is saved to the local transcript the moment they press send. After a failed call, the transcript holds a question with no answer, and the next full upload includes it.

The app uses message threads (beta, `message-threads-2026-08-12`) on Claude's Messages API, where the server briefly stores the conversation and your own copy is what you resend when a thread can't be continued. When you send the `thread` field by hand, record a turn only once its request has succeeded. In Python, where `history` is your copy, `new_messages` is the turn just sent and `reply` is the response:

```python
history.extend(new_messages)
history.append({"role": "assistant", "content": reply.content})
previous_id = reply.id
```

`previous_id` becomes `previous_message_id` on the next continue request. A reply with `stop_reason == "refusal"` skips these lines: clear `previous_id` and leave that turn out.